**Q: My fork of Anthropic's long-horizon coding agent demo can't deploy previews. My CDK stack has its own name. Could that be the cause?**

Yes, that is a known cause. LEARNINGS.md in the archived `anthropics/riv2025-long-horizon-coding-agent-demo` repository, built for the AWS re:Invent 2025 demo, audited the GitHub Actions workflows and found two hardcoded values in `deploy-preview.yml`, both marked must-fix. The first is the top-level `env.AWS_REGION`, set to `us-east-1`. The second is the flag on the CDK deploy step:

```yaml
--stack-name canopy-app-stack
```

That stack name belongs to the Canopy demo project. Any project that uses a different CDK stack name will fail to deploy the preview, which matches your symptom.